**Which model gets the next turn after a client-side refusal retry?**

Once application code has caught a refused Claude API request and resent it to a second model, the following turns also go to that second model. For instance, if a tutoring app's request is refused in the middle of a chat, the app spots the refusal itself, passes the request to its other model, and continues the chat there. Claude Platform demonstrates this client-side technique, with a sample and its result, in the example named "Retrying a refused request on another model".